The infrastructure team behind a retail-analytics product already has a system that issues identity tokens to its servers. While adding customer-paid Claude usage, the team asks how its server should prove its identity when it trades an approval code with Anthropic.

The existing system can serve if it is an OpenID Connect issuer. In Claude Platform OAuth (beta), a product's back end can authenticate its requests to `auth.claude.com` with a token from the developer's identity provider, through Workload Identity Federation. Any OpenID Connect issuer works, and Anthropic provides guides for common identity providers. This also meets a prerequisite: to offer Linked billing, where customers pay for Claude usage through their own Claude organization, a developer needs an identity provider that issues tokens to the back end, along with an OAuth app.